A language-tutoring startup sells to several schools and reaches Claude through Google Cloud. The developer plans one area per school inside a single Google Cloud project, and expects that a role handed to one school's backend will cover only that school's uploaded lesson instructions.

On Claude Models on Google Cloud (Anthropic managed), that plan won't separate the schools. The lesson bundles are custom Agent Skills, folders of instructions, scripts and resources uploaded to a workspace. Access to workspaces on this platform is controlled by the cloud provider's IAM, and an IAM role applies to every workspace in the Google Cloud project. Workspaces within one project therefore don't limit who can read, use or manage their resources. A role granted for one school's backend reaches the other schools' workspaces in that project too. Claude Platform on AWS differs, because an IAM policy there can name a single workspace.